**A workflow run died with `timeout_error` after far less than a day. I thought 24 hours was fixed. Which event tells me the real deadline?**

None does. In Claude Managed Agents (beta), `timeout_error` means that the workflow run, one execution of an agent-written program that runs many agents, reached its lifetime. Twenty-four hours is only the default. The agent can set the lifetime itself, and no event says what value it set, so an early `timeout_error` fits a shorter lifetime set by the agent.

Count paused time when you work out the elapsed time. The lifetime keeps passing while a run is paused, for example at the session's budget, and a run can end with `timeout_error` while it is still paused.